Organization setup for offering Enterprise Frontier Safeguards (EFS) to customers, a beta capability, is done once. It has three parts: accept the terms, connect your bucket (the storage that receives safety data), and create your workspaces. Amazon Bedrock has its own process for applying and setting up, and Claude Models on Google Cloud (Google managed) uses the Google Cloud setup steps for platforms instead.